**I set `max_iterations` tightly. Will a compaction eat one of my iterations, and do I need a special callback to see it?**

Neither. In the Anthropic Ruby SDK's beta tool runner, a compaction scheduled with `#compact_before_next_turn` (which needs `betas: ["compact-2026-09-04"]`) does not count towards `max_iterations`.

The compaction response, meaning the message that summarizes the conversation and replaces its earlier messages, reaches you through the same channels as any other reply. `#each_message` and `#each_streaming` yield it to your block, and `#next_message` returns it. Code that processes every message should therefore expect to see the compaction response among them.